Server-side fallback, the beta approach in which the API retries a refused request on another model inside one request, doesn't work for Claude Haiku 5.5. That model still returns classifier refusals, which are responses with `stop_reason` set to `refusal` after a safety classifier declines a request. To get an answer from another model after a Claude Haiku 5.5 refusal, use client-side fallback, a beta setting on the SDK client that sends each retry as another request, or write your own retry.